One or two tickets a day was the pace software engineer Clara Park of Delight.ai said she used to manage, and architectural questions went directly to her manager or a senior engineer. Both habits have shifted by her account. She now delegates a task, steps away, and returns once it is finished, and she enters architecture conversations with options she has already worked out. The tool she hands tasks to and thinks through decisions with first is Claude Code, and she described its main effect as "Volume, mostly."